**Worked Example: Checking That Tests Ran Before a Claude Code Session Stops**

Suppose a plugin author wants a `Stop` hook that objects when no tests were run. The advanced reference in the hook-development skill of the plugin-dev toolkit (anthropics/claude-plugins-official) supplies two solutions.

**Solution A: ask an LLM.** A context-aware prompt hook has the LLM read the transcript file and decide from its contents:

```json
{
  "Stop": [
    {
      "matcher": "*",
      "hooks": [
        {
          "type": "prompt",
          "prompt": "Review the full transcript at $TRANSCRIPT_PATH. Check: 1) Were tests run after code changes? 2) Did the build succeed? 3) Were all user questions answered? 4) Is there any unfinished work? Return 'approve' only if everything is complete."
        }
      ]
    }
  ]
}
```

This single prompt covers tests, the build, unanswered questions and leftover work, and approval depends on all of them being complete.

**Solution B: count with scripts.** The cross-event workflow spreads the job over three events. At SessionStart, one script writes 0 to `/tmp/test-count-$$` and to `/tmp/build-count-$$`. At PostToolUse, another script raises the test count by one whenever `.tool_name` is `Bash` and `.tool_result` includes the string "test". At Stop, a third script reads the test count.

Consider a session in which no Bash result contained "test". The count is still 0 when Stop fires, so the script runs these lines:

```bash
echo '{"decision": "block", "reason": "No tests were run"}' >&2
exit 2
```

The block decision goes to stderr, and the exit code is 2. Solution B examines only the test count at Stop, whereas the prompt in Solution A puts four questions to the LLM.